reels-cover-frame is the cover-planning skill in Instagram Reels Skills - Automations.app, a plugin listed in the Claude marketplace. It plans a cover for an Instagram Reel that is truthful and readable, together with the text hierarchy for that cover. The plan is meant to survive the cropping currently applied in feed and profile previews.